**Choosing the right Create Skill Version request for your platform**

The Create Skill Version endpoint adds a version to an existing skill. On all four platforms below, the request posts `files[]` form data with `Content-Type: multipart/form-data` and `anthropic-version: 2026-10-21`. The URL and credentials depend on where you call Claude.

**If you call the Claude API directly**, post to `api.anthropic.com` with your API key as a Bearer token:

```bash
curl https://api.anthropic.com/v1/skills/$SKILL_ID/versions \
    -H 'Content-Type: multipart/form-data' \
    -H 'anthropic-version: 2026-10-21' \
    -H "Authorization: Bearer $ANTHROPIC_API_KEY" \
    -F 'files[]=@/path/to/file'
```

**If you use Claude Platform on AWS**, the host name contains the region: `https://aws-external-anthropic.$AWS_REGION.api.aws/v1/skills/$SKILL_ID/versions`. Send `Authorization: Bearer $ANTHROPIC_AWS_API_KEY` and add `anthropic-workspace-id: $ANTHROPIC_AWS_WORKSPACE_ID`, which carries the workspace as a header.

**If you use Google Cloud (Anthropic managed)**, the project and the workspace are part of the URL: `https://claude.googleapis.com/v1/projects/$ANTHROPIC_GOOGLE_CLOUD_PROJECT/locations/global/workspaces/$ANTHROPIC_GOOGLE_CLOUD_WORKSPACE_ID/invoke/v1/skills/$SKILL_ID/versions`. The Bearer token comes from gcloud, as in `Authorization: Bearer $(gcloud auth application-default print-access-token)`.

**If you use Microsoft Foundry**, the host name begins with your resource and the path begins with `/anthropic`: `https://$ANTHROPIC_FOUNDRY_RESOURCE.services.ai.azure.com/anthropic/v1/skills/$SKILL_ID/versions`. Authentication uses `api-key: $ANTHROPIC_FOUNDRY_API_KEY`.

| Platform | Credential header | Where the workspace appears |
|---|---|---|
| Claude API | `Authorization: Bearer` | Not in the example request |
| Claude Platform on AWS | `Authorization: Bearer` | `anthropic-workspace-id` header |
| Google Cloud (Anthropic managed) | `Authorization: Bearer` with a gcloud token | URL path |
| Microsoft Foundry | `api-key` | Not in the example request |

Of the four example requests, the Microsoft Foundry one is alone in using an `api-key` header in place of `Authorization: Bearer`.